Before an application executes its own tool on behalf of an agent in Claude Managed Agents, it has to confirm that the call is allowed. That information is the `evaluated_permission` on the `agent.custom_tool_use` event, which the agent emits to request the call. For an allowed call, the application does the work and reports the outcome by sending a `user.custom_tool_result` event. This exchange of two events, with the permission check between them, is how custom tools operate.